**Building the verdict response for Inference hooks. Size cap? Gzip OK? Extra JSON fields?**

Anthropic reads no more than 64 KiB of the response body from your AI security server, the HTTPS service that decides on requests for a Claude Enterprise organization's Inference hooks. An oversized body is a webhook failure. Gzip is out, because the body has to be uncompressed. Redirects aren't followed, so answer at the configured URL itself, and don't rely on cookies, which are ignored.

Extra fields are fine. Anthropic ignores any field in the verdict that it doesn't know, so a richer object can sit next to the documented ones:

```json
{
  "action": "allow",
  "my_scanner_score": 0.02
}
```

In that example, `my_scanner_score` is a field of your own that has no effect on the verdict.